**Claude Code works through our Google Cloud project now. What should I keep handy for other tools, and how do I call Claude from my own code?**

Hold on to two values: your Google Cloud project ID and your region. Claude Code, Claude Desktop and the SDK clients each ask for them when reaching Claude on Claude Models on Google Cloud (Google managed), which runs on Agent Platform, formerly Vertex AI. For your own code, install an SDK and make requests with the `AnthropicVertex` client. The name tells you the service: clients containing Vertex belong to Google managed, whereas clients containing GoogleCloud belong to the separate Anthropic managed service.